The Claude Agent SDK uses one `claude` CLI subprocess per session, so N concurrent sessions take N subprocesses. Each subprocess has a process tree of its own and a transcript file of its own. The working directory is different: by default every one of these subprocesses inherits your application's working directory, unless you pass a distinct `cwd` option to each session's `query()` call.